Tradeoff levers in Claude API cost optimization, such as effort, budgets and model choice, exchange cost for intelligence and need eval evidence before being applied. Where no eval covers the code path, or no outcome check exists at all, they stay unapplied proposals. Free wins such as prompt caching, which cut cost without cutting output quality, can still be applied there and measured on cost only, with that limit stated. A manual before/after review of a handful of real answers can gate a free win, never a tradeoff.